# Decision Guide: Adjust, Pivot, or Return to the Idea Stage

A founder whose MVP has stalled has three paths, according to Anthropic's "The Founder's Playbook: Building an AI-Native Startup": adjust, pivot, or return to the Idea stage. The guide's MVP stage chapter advises letting the answers from a diagnostic run with Claude determine which one to take.

**When does this decision come up?** The guide's threshold is three or more completed iteration cycles with no meaningful movement toward the founder's product-market fit (PMF) benchmarks. The diagnostic comes first, and the choice of path follows it.

**What does the founder ask Claude?** There are three questions, and two of them echo possibilities the chapter raises about why data may not support the current product.

| Question for Claude | Related point in the chapter |
|---|---|
| Does one segment in the data respond differently than the rest? | Users who aren't converting may never have been the right target, and the right audience is often already in the data but underweighted. |
| Is the gap between designed value and experienced value a problem of positioning or of product? | A change to onboarding, messaging, or core feature emphasis can potentially fix weak resonance without changing what was built. |
| What would have to be true for the current product to find genuine PMF, and is that realistic given what the founder sees? | The disconnect may run deep enough to require a more fundamental change. |

**How should a stalled result be read?** The guide treats results that don't confirm the starting direction as the system working, since the MVP stage is designed to surface that information before a founder over-invests in the wrong answer.